**Session log, annotated: one Claude Opus 5.6 coding run**

This illustrative timeline follows an application that calls Claude Opus 5.6 through the Claude API and runs the model's commands.

**00:00** The model starts a build that lasts 40 seconds.

**00:40** The command passed the 15-second mark, so the application sends Anthropic's slow-command reminder as a system message. It opens, "One of your commands was slow. From now on, make slow commands finish sooner."

**01:05** A 25-second script ends. Reminders are capped at one per minute, so none is sent. The first stays in the conversation history, as every reminder should.

**02:00** The model prepares the test suite. The reminder asks it to divide slow commands into mutually independent parts and run them together in a single tool call, while still running every usual test and check, slow ones included, as often as before. Speedups that could overload the machine, damage the project, or reduce reliability are off limits.

**03:00** A directory the model did not create is in the way. The reminder tells it to inspect the contents before deleting, and to ask first if anything inside is something the user never mentioned. Normal authorization requests continue, and so does the work if the user asked the model to keep going.

**04:00–11:00** An integration test takes seven minutes. The prompt cache lasts 5 minutes by default and could expire during this wait, a risk worth planning for since Claude Opus 5.6 can be more likely to run long commands. This application uses the 1-hour cache duration. Its writes cost more, yet in Anthropic's testing tasks with long commands came out about 20–25 percent cheaper.